**Briefing: setup answers that steer the rest of the ai-governance-legal plugin**

Several skills in the ai-governance-legal plugin, part of Anthropic's claude-for-legal GitHub repository, act on what a legal team says during the cold-start interview, the plugin's setup conversation.

**Regulatory scope.** Part 2, "Regulatory footprint" (2-3 min), asks which regulations are really on the team's radar. A regime that the user does not mark in scope is one that /policy-monitor does not watch. The stated scope is also the baseline against which /reg-gap-analysis diffs new regulations.

**Contracts and posture.** The footprint covers more than laws. The interview asks whether enterprise customers require AI disclosures, impact assessments or AI-specific DPA (data processing agreement) terms. A calibration question then places the team on a spectrum: "Some teams are in full compliance mode for one or more AI-specific regimes; others are focused primarily on contract commitments from enterprise customers. Where are you on that spectrum?"

**Red lines.** A red line is an AI use case that gets an automatic no. Part 3 asks: "What's the use case that's an automatic no — the thing someone could propose and you'd stop them immediately without needing to think about it?" The answer goes to /use-case-triage. That skill compares each proposed AI use case with the red lines before it does anything else, and a proposal on the list is flagged as an automatic stop.

**Prompts for a slow answer.** Users who are slow to name a red line can be probed with common categories that the skill lists:

- biometric data
- emotion detection
- political/religious inference
- fully automated adverse decisions affecting employment or credit
- uses involving children

These are categories to ask about, and the user decides which of them count as red lines.